**`org-plugins/` is trusted as admin-provisioned (macOS and Windows)**

When `org-plugins/`, the system-wide organization plugins directory, exists on a device, Claude Desktop on 3P treats it as a source that an admin provisioned. Only administrators should therefore be able to create or modify it. On Windows, the app reads the directory from `Program Files`, not `ProgramData`, to keep it administrator-only. On macOS, make `root` the owner of the directory, everything in it, and the `Claude` folder above it, and give group and others no write access to any of them.